The session event stream gives a developer four abilities over a Claude Managed Agents (beta) session: sending events, streaming responses, interrupting the session, and redirecting it while it runs. Sessions with an outcome, a goal graded against a rubric, use it too. There, a `user.message` event directs the agent's work as it progresses, and a `user.interrupt` event pauses work on the current outcome.